**One of my hookify rules keeps blocking things I actually want to do. How do I loosen it?**

The hookify plugin's `/hookify` command file offers two fixes for blocking that seems too strict. The first is to edit the rule file and change `action: block` to `action: warn`, so that the message is shown but the operation is allowed:

```markdown
---
name: warn-dangerous-rm
enabled: true
event: bash
pattern: rm\s+-rf
action: warn
---
```

The second is to adjust the rule's pattern to be more specific, so that it matches fewer operations. Whichever edit you make, the change takes effect on the next tool use, with no restart.